Runway is a company that builds foundational AI for how the world creates, and it offers products for creative teams, developers and robotics. Anthropic's customer case study on Runway reports that more than 70M people and 95% of the Fortune 100 use it. They make video, images and audio with more than 80 leading generative media models, a set that includes Runway's own, and they reach those models in the Runway app or through Runway's API and MCP.